Ingrid, an engineer at a news-monitoring startup, counts her agents' web lookups by hand from logs and keeps one lump figure for tokens written to the prompt cache. She wants a finer breakdown for each thread when it is put away.

Archive Session Thread, in the Claude API's Managed Agents beta, returns the thread with a cumulative `usage` object. Anthropic's example response splits two of its fields further:

```json
"cache_creation": {
  "ephemeral_1h_input_tokens": 0,
  "ephemeral_5m_input_tokens": 0
},
"server_tool_use": {
  "web_fetch_requests": 0,
  "web_search_requests": 3
}
```

`cache_creation` holds the tokens used to create prompt cache entries, broken down by cache TTL (entry lifetime). `server_tool_use` counts server-executed tool usage across all turns, with fetches and searches listed separately. Ingrid's code allows for gaps: `usage` is null until the thread's first idle transition, and `server_tool_use` is absent until server-tool tracking is available for the thread.